**The nightly security inventory workflow, step by step**

The security inventory workflow of the Plugins API (Claude Enterprise only) finds and downloads plugins that need review. It runs nightly in four steps:

1. List every plugin with `GET /v1/organizations/plugins?limit=100`, paging until `next_page` is `null`.
2. Flag plugins using their `reach` (how far a version reaches on members' machines and beyond) and `content_scan` (the scan result).
3. Download the flagged versions for review.
4. Take a plugin away from members if needed, either reversibly (organization-owned plugins) or permanently.